**Code review: a CreateSession body for Claude Managed Agents**

A pull request proposes this JSON body for a session in the Managed Agents beta (`anthropic-beta: managed-agents-2026-04-01`). The author wants one session to use a different system prompt and a specific commit.

```json
{
  "agent": "agent_abc123",
  "environment_id": "env_abc123",
  "system": "You review pull requests.",
  "resources": [
    {
      "type": "github_repository",
      "url": "https://github.com/owner/repo",
      "authorization_token": "ghp_..."
    }
  ],
  "initial_events": [
    { "type": "system.message", "content": [{ "type": "text", "text": "Be brief." }] },
    { "type": "user.message", "content": [{ "type": "text", "text": "Review the auth module." }] }
  ]
}
```

**Comment 1: `system` is in the wrong place.** It belongs to the agent, as do `model`, `tools`, `mcp_servers` and `skills`. A session can change them only through the overrides form of `agent`. Besides a plain ID string and `{type: "agent", id, version}`, the field accepts this:

```json
{
  "agent": {
    "type": "agent_with_overrides",
    "id": "agent_abc123",
    "system": "You review pull requests. Be brief."
  }
}
```

**Comment 2: remove the `system.message` event.** `initial_events` admits `user.message` and `user.define_outcome` only. System messages are excluded, and so is every tool-result kind. Because validation is all-or-nothing, the valid user message does not get through while the invalid entry sits beside it. Keep the list to 50 events or fewer. Once it validates, the create call sends the events and starts the agent loop.

**Comment 3: nothing pins the commit.** With no `checkout`, the session works from the default branch. Add `"checkout": { "type": "commit", "sha": "..." }` to the resource. A named branch would use `{ "type": "branch", "name": "main" }` instead.